A wholesale bakery's ordering assistant pushes everything it pulls from Anthropic onto one internal queue. The worker on the other end must tell a flagged case from a message about cases, and sometimes needs to look one case up again.

Objects from the Safety Cases API (beta, part of the Compliance API) label themselves in `type`:

- A Safety Case is a `compliance_review_case`, with an ID like `rvc_01Hq3Zt8KpWv5NcR2yLbXs7D`.
- A Safety Notice, a message from Anthropic, is a `compliance_review_notice`, with an ID like `rvn_01Jt5Yw2MnQx8VbK4zRcHd6F`.

Both lists share one wrapper: the objects are in `data`, beside a `next_page` value for paging. The worker can switch on `type`, and it reads a single Safety Case with `GET /v1/compliance/review/cases/{case_id}`, for example using an ID from a notice's `case_ids`. Every request carries the `anthropic-version` header.